**Q: We have internal reports written to our own template, a heap of ordinary prose, and some source code. How do I decide how to split each for RAG with the Claude API?**

The choice in a RAG (Retrieval Augmented Generation) pipeline depends on your use case and on what you can guarantee about the documents. Your three piles line up with three strategies:

- **Internal reports:** structure-based chunking, which splits on headers, paragraphs and sections, gives the best results when you control document formatting.
- **Ordinary prose:** sentence-based chunking, which groups individual sentences into chunks, is a good middle ground for most text documents.
- **Source code:** size-based chunking, which cuts equal-length strings, is the most reliable fallback and works with any content type, including code.